A backend engineer asks Claude to fix a failing call in a small server that talks to hosted agents. His worry is that the assistant will write a plausible-looking field name that the API does not accept.

The Managed Agents MCP server (TypeScript) quickstart in anthropics/claude-quickstarts addresses this in its CLAUDE.md, the file of project instructions for Claude. When a user asks to set up, extend or debug the server, the first instruction is to invoke the `/claude-api` skill:

```
/claude-api
```

That skill loads the full Managed Agents API reference, covering agents, sessions, events and environments. CLAUDE.md tells Claude to treat that reference as the authority for any SDK call, and it adds the plain warning "Don't guess field names." This step comes before reading `./skill.md`.